Two long identifiers sit in Mei's notes, `apr_01SvpyRQK3nN6eH9uhRA7n1q` and `capp_011CZkZjLP1cWxj5EtMmdgbq`, and she has forgotten which goes where in the URL for looking up a Claude Tag network rule.

The prefixes settle it. The Claude API's beta Get Bundle Domain endpoint, which retrieves one Bundle Domain (a Bundle's network rule), takes two path parameters, both strings. `bundle_id` identifies the Bundle and starts with `capp_`. `domain_id` identifies the Bundle Domain and starts with `apr_`.

The path template is `/v1/organizations/claude_tag/bundles/{bundle_id}/domains/{domain_id}`, so the `capp_` value follows `bundles/` and the `apr_` value follows `domains/`. Mei's request becomes:

```
GET /v1/organizations/claude_tag/bundles/capp_011CZkZjLP1cWxj5EtMmdgbq/domains/apr_01SvpyRQK3nN6eH9uhRA7n1q
```

Note that `domain_id` holds the rule's identifier, while hostnames such as `example.com` appear in the response under `match`.